**Q: The "Classification with Claude" cookbook is just one notebook, right? Nothing else in the folder?**

No, the notebook has two directories beside it. In Anthropic's claude-cookbooks GitHub repository, the README in `capabilities/classification/` lists three items as the folder's contents:

- `guide.ipynb` is the main tutorial notebook.
- `data/` holds the data files for examples and testing.
- `evaluation/` holds the evaluation scripts, which use Promptfoo.

The tutorial itself, on using Claude for classification tasks with complex business rules and limited training data, is in `guide.ipynb`. The files for examples and tests are kept in `data/`, and the evaluation scripts have their own instructions in `evaluation/README.md`.